**Which API key works for Claude Platform on AWS in Claude Desktop on 3P?**

*I already have an API key from the Claude Console. Can I paste it into the "AWS API key" setting, ideally through the Admin Console so everyone gets it?*

No on both counts. "AWS API key" is the managed-configuration key `inferenceAnthropicAwsApiKey`, a string available since version 19.9903.0 of Claude Desktop on 3P. It takes a key generated in the AWS Console, under Claude Platform on AWS. Claude Console keys do not work in this setting, so generate a new key on the AWS side.

The setting is also not available in the Admin Console. It can be set in an MDM profile or the local configuration file, or returned from a bootstrap server.